**Why an unmapped upstream still gets requests**

Leaving an upstream out of a model's `upstream_model:` map in `gateway.yaml` doesn't exclude it when the model is a built-in Claude model and the provider has a default ID for it. The Claude apps gateway still tries that upstream in its turn and uses the default ID, while a map entry would only replace the ID sent. This holds for upstreams with no `models` list and no `groups` list, and it's known as built-in model routing.